**The Oxford Economics Plugin in the Claude Marketplace**

Among the plugins listed in the Claude marketplace is one named Oxford Economics. Its listing calls it an MCP connector, the link through which Claude reaches Oxford Economics material, and introduces it with the line "Access Oxford Economics’ trusted economic analysis and data directly in Claude."

The material it opens up is of two broad kinds. One is written work, meaning Oxford Economics' research and reports. The other is quantitative, meaning its economic data and forecasts. The stated purpose is to help users answer questions in four areas: economies, markets, sectors, and regions.

Claude reaches this material through tools, the named functions that a connector makes available. The Oxford Economics connector includes two of them, EconomicAnalysis and EconomicData.

The listing also names the outputs that the connector can be used to generate from Oxford Economics sources. In its order, they are concise explanations, summaries, report-backed analysis, assumptions, risks, conclusions, and data tables.

A caution accompanies the description. Users are told to use plugins only from developers they trust. The reasons given are that Anthropic does not control which tools developers make available, and that it cannot verify that those tools will work as intended or that they won't change.